**Pair diff: the per-fix test**

A pair diff is the result of running `prefix_diff.py` on a first-break pair, the two Claude API requests between which a conversation first lost its preserved thinking (a check on models such as Opus 5.5+). It lists attribution lines, one per history edit. As a test it asks one thing of a fix: has the line this fix targets left the output? If so, the fix is correct, even while other lines remain. A diff whose attribution line goes to MATCH is kept.